Supporting open research and informing the public can involve people outside Anthropic, for example journalists or external researchers. Anthropic may give such select third parties information from Anthropic Interviewer, its research survey tool, when the session was completed on or after March 23, 2026. Where applicable, this follows the choices made by the participant in the session. The information concerned is what Anthropic calls Study Participation Data: interview responses, associated account data, and study and participation metadata.